# Worked Example: Three QuickDesign Errors in One Session

This example follows a hypothetical user who wants to look up a competitor in QuickDesign's Spy Brands ad library. The responses follow the quickdesign skill from the anthropics/claude-plugins-community repository. QuickDesign is reachable either through its CLI or through a remote MCP server that claude.ai adds as a custom connector.

**Finding the surface.** The user has not said where they are working. For this situation the skill supplies a question, since the answer decides which surface the agent calls into: "Are you running this in Claude Code (with the CLI installed) or in claude.ai (web)?" The user answers that they are on the web, so they add `https://app.quickdesign.io/api/mcp` as a custom connector.

**First error.** The screen shows "Connector failed to authorize". The skill attributes this, as a likely cause, to a blocked popup or blocked third-party cookies. The user allows popups for claude.ai; an Incognito window is the other listed thing to try.

**Second error.** Later in the chat, a call to `quickdesign_spy_search_brands` fails with `401 invalid_token`. A race during refresh-token rotation is the likely explanation, and claude.ai will auto-refresh on the next call. The user retries the same prompt.

**Third error.** Suppose a tool then returns `403 forbidden`. Here the skill points at the account: the tool likely requires a paid plan or a specific scope, and the user does not have the entitlement, just as would be the case in the CLI.